Claude Code reached the venture firm Airtree before Claude Cowork did. Partner Jackie Vullinghs said a few employees got hooked on it over the winter break and saw dramatic productivity improvements from creating Skills that automated routine tasks. Bringing the whole team onto the terminal, where Claude Code was being used, felt hard. Cowork came out in January, and Vullinghs said its accessible UI made onboarding easy for the team and removed that technical barrier.